**The lock option in group settings on the Claude for Government Config page**

The lock option in an organization's group settings on the **Config** page was mostly removed in Claude for Government release 2026.11.19.1. It remained on three lists: **Allowed connectors**, **Approved plugin sources**, and **Blocked plugin sources**. The release left previously saved values and locks as they were, and an administrator can still remove a lock that was saved earlier.